A marketing consultant is preparing a store-listing review for a client's fitness app. The client wants a short list of next steps, and the consultant wants to know what the review will cost in credits before any are spent.

In the AppFollow AI Toolkit plugin from the Claude marketplace, the command for this is:

```
/aso-audit
```

It runs a read-only ASO (app store optimization) audit of one app. Each market gets eight scored checks, and the audit gives up to three dated priorities, which suits a client who wants a short list. The command states the credit cost before the first paid call, so the consultant sees the price at the point where nothing paid has yet run.